A backend developer on a hotel booking chatbot has volunteered to link the company's Azure vault to Claude. He can view the vault, but he isn't sure whether his account can finish the job or whether he needs an administrator beside him.

Setting up customer-managed encryption keys (CMEK) for Claude with Azure Key Vault takes three abilities in Azure:

- Creating keys in the key vault.
- Assigning RBAC (role-based access control) roles on that vault.
- Creating service principals in the Entra tenant.

The third ability comes with the Application Administrator role, the Cloud Application Administrator role, or an equivalent custom role. Each ability matches a step of the setup. He creates a service principal for Anthropic's application, creates the key, and assigns a role that gives the service principal access to the key.